**Q: I heard the deal-team-summary output ends with a menu of next steps, and that the options can be adapted to the brief. Is that right?**

That's right. The deal-team-summary skill, in the corporate-legal plugin of Anthropic's anthropics/claude-for-legal repository, tells Claude to end with a next-steps decision tree, following the `## Outputs` section of `CLAUDE.md`. Five default branches exist: draft the X, escalate, get more facts, watch and wait, and something else. The skill calls these "a starting point, not a lock-in" and instructs Claude to customize the options to what it just produced. Choosing a branch is left to the attorney: "The tree is the output; the lawyer picks."